Something is wrong in the chat pane of a local-elections explainer for Mac, and its developer can't tell whether the fault is his interface code or his Claude setup. He wants a known-good program with no UI to compare against.

The repository for Claude for Foundation Models, the beta Swift package for Apple's Foundation Models framework, ships one. `Examples/ClaudeExample`, in `github.com/anthropics/ClaudeForFoundationModels`, is a complete, runnable command-line target. It streams a chat turn to the terminal, so he can watch text arrive without any views involved.

His app also relies on current information from the web, and the example can exercise that too: the `--search` flag turns on server-side web search for the turn. The one constraint is the machine. The target needs a macOS 27 host to run, and macOS 27 is in beta.